**Q: A colleague told me that the initiating-coverage skill prefers an exit multiple for terminal value. True?**

A: No. In Task 3 (Valuation Analysis) of the skill in Anthropic's anthropics/financial-services repository, perpetuity growth is the preferred method and the exit multiple is the alternative. Perpetuity growth starts from the final-year unlevered free cash flow (FCF) and uses WACC, the weighted average cost of capital:

```
Terminal Value = FCF(2029) × (1 + g) / (WACC - g)
```

The perpetual growth rate g is typically 2.0-3.0%, should not exceed long-term GDP growth, and is 2.5% in the base case. In the skill's example, $500M of FCF, g of 2.5% and a 10.8% WACC give $6,175M.